**Our Claude Enterprise rollout plan keeps using the word "surface." What does that mean, and do we have to ask for each one separately?**

A surface is a place where your members use Claude. A single Claude Enterprise contract can include several of them, for example Claude chat, Claude Cowork, Claude Code and Claude for Microsoft 365. Under most Claude Enterprise contracts, every surface the contract covers is already available for your organization to switch on. That holds for most contracts rather than all of them, so confirm what yours covers before you plan around a particular surface.